The circuit breaker in Inference hooks, the Claude Enterprise feature that holds prompts and tool calls for an allow or deny verdict from an organization's AI security server, trips when webhook failures attributable to that server are sustained. A trip halts enforcement. Anthropic stops contacting the server, and the organization's **Failure handling** choice governs every inspected request instead. If **Block the request** is the selected option, the organization's users stay blocked until the breaker resets.